To find out which custom role switched on a feature for a Claude Enterprise member, an admin looks for the "Granted by [role name]" label on a Capabilities tab. Beside it, a Permissions tab reports whether each admin area resolves to No access, Can view, or Can manage, and a Connectors tab reports effective connector permission levels. Nothing can be altered from these tabs; adjustments are made to the roles assigned to the member's groups. The three tabs, along with a list of assigned roles, make up the "View effective role" modal.